The support dashboard that Kwame built shows one tile per Claude API session, and staff refresh the page by hand to see whether a session is waiting, working or needs someone's attention. He wants the tiles to change by themselves.

Session events in the Claude API's beta webhooks fit this. The types include `session.created`, `session.pending`, `session.running`, `session.idled`, `session.requires_action`, `session.archived` and `session.deleted`. Each carries `session_id`, the ID of the session that triggered the event, which tells Kwame which tile to update. In plain Python:

```python
LABELS = {
    "session.pending": "Pending",
    "session.running": "Running",
    "session.idled": "Idled",
    "session.requires_action": "Requires action",
}
data = payload["data"]
if data["type"] in LABELS:
    tiles[data["session_id"]] = LABELS[data["type"]]
```

Other session types exist too, such as `session.status_idled` and `session.thread_created`, so unmatched names should not crash the handler.